Trying to turn thinking off on Claude Opus 5.6 ends in a rejected request. Messages API code written for Claude Sonnet 5, or for Claude Opus 4.1, 4.5, 4.6, 4.7, 4.8 or 5, may still send `thinking: {"type": "disabled"}` after its model ID becomes `claude-opus-5-6`. The API answers with status 400, and the error text names both the rejected type and the settings to use in its place:

```text
"thinking.type.disabled" is not supported for this model. Use "thinking.type.adaptive" and to minimize thinking, set "output_config.effort" to "low".
```